Activity is being recorded in a robotics company's research organization, and its admin can't recall enabling anything. Last week a developer in the sister operations organization accepted the terms for a safeguards program to cover a fleet-diagnostics agent.

That acceptance is the likely cause. Accepting the terms for Enterprise Frontier Safeguards (EFS, in beta) on Claude Models on Google Cloud (Anthropic managed) turns on the Compliance API, which starts recording activity. It does so for the accepting organization and for any other eligible organization linked to the same Verification Portal profile (portal.anthropic.com). Organizations linked after acceptance can get it too.

In a Claude Console organization that has EFS, admins can't turn the Compliance API off themselves. Its reach has a limit: it doesn't spread from a Claude Console organization to its parent organization or to the other organizations under that parent.